**What do "integrity" and "provenance" mean in practice for Agent Skills at a large company?**

They come down to two controls. The first is checksums: once a Skill has been reviewed, compute a checksum of it, and verify that checksum at deployment time. A mismatch tells you that the Skill about to be deployed for Claude is not the one your reviewers approved. The second is signed commits in the repository where your Skill directories are stored. These ensure provenance, which is the record of where a change came from. An enterprise versioning strategy for Agent Skills uses both, because one covers the content being deployed and the other covers its origin.